A graduate student, Tomás, has a spreadsheet of chemistry questions and a vague plan to "test Claude on them." He is unsure which columns the sheet needs.

The Claude Cookbook recipe "Building evals" (March 3, 2024) gives him a layout. An eval, meaning a structured test of a model on a task, typically has four parts:

1. **Input prompt:** the text fed to the model, from which Claude generates a completion.
2. **Output:** what comes back when the input prompt runs through the model being evaluated.
3. **Golden answer:** the reference that the output is compared against.
4. **Score:** a result produced by a grading method (code-based, human or model-based) that represents how the model did on the question.

Tomás writes the inputs and golden answers beforehand. The outputs and scores are produced each time he runs the test.